**Briefing: how the Zoom Meetings API inventory breaks down**

*Subject.* The file `partner-built/zoom-plugin/skills/rest-api/references/meetings.md` belongs to the partner-built Zoom plugin in anthropics/knowledge-work-plugins, Anthropic's GitHub repository. It presents itself as the authoritative list of Meetings endpoints, a mirror of Zoom's official API Hub OpenAPI document whose methods and paths come from that document's `paths` object.

*Totals.* The file counts 19 tags, 128 path templates and 183 endpoint operations. A tag is a named group of related operations.

*Operations per tag, largest first:*

| Tag | Operations |
|---|---|
| Webinars | 53 |
| Reports | 23 |
| Cloud Recording | 17 |
| Devices | 13 |
| Meetings | 13 |
| Invitation & Registration | 10 |
| TSP | 8 |
| Polls | 7 |
| Archiving | 6 |
| In-Meeting Features | 5 |
| Tracking Field | 5 |
| H323 Devices | 4 |
| Live streaming | 4 |
| SIP Phone | 4 |
| Summaries | 3 |
| Surveys | 3 |
| In-Meeting Apps | 2 |
| Templates | 2 |
| PAC | 1 |

*Reading the table.* Webinars alone holds more operations than Reports and Cloud Recording combined. At the other end, PAC has a single operation, and In-Meeting Apps and Templates have two apiece. Devices and H323 Devices are separate tags.

*Caution before building.* The endpoint tables give a method, path, summary and operation ID for each entry. According to the reference, scope names are defined per operation and frequently use granular names. It directs developers to the Zoom API Hub page for the specific operation, where the exact scopes should be confirmed before implementation begins.